If Claude in Claude Code has no tool for entering or leaving a git worktree, or its attempts to call `EnterWorktree` and `ExitWorktree` are refused, look at the permission settings. Claude Code takes both tools away, or rejects calls to them, when the setting `permissions.blockWritesOutsideWorkingDirectories` has been turned on. The effect covers the pair together, the entry tool and the exit tool alike.